**Q: What kinds of data does Coinversa Pulse cover? Short list, please.**

Coinversa Pulse, the Claude marketplace plugin for Hyperliquid data, covers these categories:

- live positions
- liquidations
- open interest
- funding
- order-book depth
- full trading history with PnL (profit and loss)
- HIP-4 prediction and outcome markets

The first five describe the state of a market and the positions in it. Trading history adds the record of past trades together with their profit and loss. The last item extends coverage to the prediction and outcome markets known as HIP-4, which the plugin handles with its own set of tools.